The Claude 4 Invite Contest chose its winners at random, 10 of them each day, with selections running from May 27 to June 4. Each winner's prize was four months of the Max plan for the Claude apps. Participants got into the drawings by referral: one entry for every unique new user who signed up for Claude with their link and sent at least one message.